One of the documents a dentist sends his prospective advisor is a blurry phone photo, and another is a statement from long ago. The advisor's assistant fears these flaws will be smoothed over and the numbers treated as solid.

Anthropic's Claude for Financial Advisors plugin, through its prospect-intake skill, instructs Claude to normalize everything, meaning put all files and accounts into one consolidated view, and to flag data-quality problems as it goes instead of silently working around them. The skill lists four kinds of problem:

- illegible or partial scans
- missing cost basis
- stale statement dates
- accounts that appear duplicated across files

The dentist's blurry photo falls under the first, and his old statement under the third. These flags later appear in the Data Quality Flags section of the Analyst Handoff, the internal document for the firm's analysts, called out per account or line item.